`azure.workload.identity/use: "true"` is the label required on an Azure Kubernetes Service (AKS) pod that uses Entra Workload Identity to authenticate to the Claude API. The pod must also run as the service account annotated with `azure.workload.identity/client-id`, set through `serviceAccountName`. With both in place, the `azure-workload-identity` webhook injects `AZURE_FEDERATED_TOKEN_FILE`, `AZURE_CLIENT_ID` and `AZURE_TENANT_ID`.

```yaml
apiVersion: v1
kind: Pod
metadata:
  name: inference-worker
  namespace: inference
  labels:
    azure.workload.identity/use: "true"
spec:
  serviceAccountName: claude-inference
  containers:
    - name: app
      image: your-registry/inference-worker:latest
```